**Sending conversation history to Claude**

To continue a conversation through the Claude Messages API, you list its earlier turns in order, giving every turn a `role` and `content`:

```json
[
  {"role": "user", "content": "Hello there."},
  {"role": "assistant", "content": "Hi, I'm Claude. How can I help you?"},
  {"role": "user", "content": "Can you explain LLMs in plain English?"}
]
```

This back-and-forth between `user` and `assistant` is the pattern the models are trained on, and back-to-back turns from the same role get merged into a single turn. The array is capped at 100,000 entries per request and is passed as the `messages` parameter.